Checking a Zoom Meeting SDK integration on Linux can follow a set order. A developer begins by confirming the integration surface, moves to the required credentials, then verifies lifecycle order, then event/state handling, then cleanup and upgrade posture. Quick probes follow those five confirmations, and a fast decision tree for matching symptoms to causes comes after the probes. This ordering comes from the "Meeting SDK Linux 5-Minute Preflight Runbook" in the Zoom plugin of Anthropic's knowledge-work-plugins repository.